"Optimize this payment processing function and benchmark results" is a sample prompt for getting both a performance fix and a way to measure it. Anthropic says that after bottlenecks have been found, its terminal coding tool builds a step-by-step workflow for generating tests, validating improvements and preventing regressions, and is able to produce benchmark code for measuring the gains. The prompt and the description concern Claude Code and come from "Optimize code performance quickly," dated October 6, 2025.